Kwame builds a backup utility sold to customers who reach Claude in different ways. He needs to know where he can fetch a skill version's files and what changes from one platform to the next.

The Download Skill Version Content endpoint (beta), which returns a zip archive, has documented examples for four platforms. All four URLs end in `/v1/skills/{skill_id}/versions/{version}/content`, while the host and authentication differ:

- Claude API: `api.anthropic.com`, with the API key as a Bearer token
- Claude Platform on AWS: `aws-external-anthropic.$AWS_REGION.api.aws`, with AWS SigV4 request signing
- Google Cloud (Anthropic managed): `claude.googleapis.com`, with a gcloud access token as a Bearer token
- Microsoft Foundry: `$ANTHROPIC_FOUNDRY_RESOURCE.services.ai.azure.com`, with an `api-key` header

Kwame keeps one shared path ending and writes a small adapter per platform for the URL prefix and credentials.